The Blender connector is added from within Claude Desktop: browse connectors, search for Blender, and add it. That step alone does not complete the setup. The connector also requires an add-on installed in Blender, and its page in the Claude Desktop Directory carries a note saying so next to an Install button.